**Finance wants our Claude spend down. Most of it goes to weekly report summaries that get read days later. Is there a cheaper way to send the same calls?**

Yes, send them through the Message Batches API. Requests submitted to `POST /v1/messages/batches` are Messages API requests processed asynchronously, and they cost 50% of standard prices, which halves the bill for that workload.

What you give up is the immediate answer. You submit the requests as a batch and collect the results later. Most batches complete within 1 hour, and the maximum is 24 hours, so summaries that sit unread for days fit comfortably. Any call where a person is waiting on the reply should stay on the regular Messages API, because a batch can take hours.